**What can I learn about chat usage in our org? Also, some of our projects don't appear in the per-project list.**

On Claude Team and Enterprise plans, Analytics > Claude Chat covers three areas. Chats: chats per day, the percentage of users with 1 or more, totals and top members. Projects: projects created per day, the percentage of users with 1 or more, the users, conversations and messages for each project, and top members. Artifacts: artifacts created per day, the percentage of users with 1 or more, and the top 10 users.

Missing projects may be down to version. Project metrics cover classic projects only. Activity in the new version counts toward the product it bills to, and the dashboard gives no per-project breakdown for it.